# Token errors behind the self-hosted Agent Proxy: questions and answers

These questions concern Claude Code self-hosted runners that register through the self-hosted Agent Proxy.

**Where are the tokens that the Anthropic API accepts directly?**
The proxy has them. These runner and session tokens, called Anthropic tokens, are kept in the proxy's memory, and the proxy adds them to requests for some API routes, including model calls.

**My wrapper script prints `decode-token error: this is a proxy session token`. Is something broken?**
No, the message is expected, since the session's token works only through the proxy. Action is called for if a wrapper script or lifecycle hook needs the claims in the token. In that case, register the runner directly with Anthropic and then start a new session. Direct registration requires direct access to the Anthropic API, which sessions can use too while it is open.

**What does the 403 `proxy refused: with no live session, this credential carries only its own calls` mean I should check?**
Begin with whether the session has ended. Then look at who sent the request. When the refused request came from the runner and your setup strips the `Authorization` header, the fix is to register that runner directly.

**A program that a session started gets a 401 from the Anthropic API. Why?**
One cause is timing: the program read a token before the session's token refreshed, so it is still using the earlier one. Have the session start the program again. This is one possible cause of a 401, not the only one.